A Claude user who clicks "Text me a code" during setup and gets a message that setup isn't possible may belong to an organization on the Enterprise plan, or to one that requires single sign-on (SSO) for their email domain. In both situations, texted sign-in codes aren't offered. Outside them, people on Free, Pro, Max, Ultra, or Team plans can use the feature, whose name is two-step verification by text message.